While restoring a backup of self-hosted Claude Managed Agents on Kubernetes, an engineer at a chip-design firm tries to copy a session's simulation results from `/workspace`, but `kubectl` finds no pod for the sandbox.

A temporary pod can reach the files. With `jq` installed and `$SANDBOX` set to the sandbox's name, this builds one from the sandbox's pod template, mounting the persistent volume claim `workspace-$SANDBOX` read-only:

```bash
kubectl -n cma get sandbox "$SANDBOX" -o json | jq --arg volume "workspace-$SANDBOX" '{
  apiVersion: "v1", kind: "Pod", metadata: {name: ("copy-" + $volume)},
  spec: (.spec.podTemplate.spec | {
    runtimeClassName, nodeSelector, tolerations, imagePullSecrets, securityContext,
    automountServiceAccountToken: false, restartPolicy: "Never", terminationGracePeriodSeconds: 1,
    containers: [.containers[] | select(.name == "worker") | {
      name: "copy", image, resources, securityContext, command: ["sleep", "3600"],
      volumeMounts: [.volumeMounts[] | select(.mountPath == "/workspace") | .readOnly = true]}],
    volumes: [{name: "workspace", persistentVolumeClaim: {claimName: $volume, readOnly: true}}]})}' \
  | kubectl -n cma create -f - &&
  kubectl -n cma wait "pod/copy-workspace-$SANDBOX" --for=condition=Ready --timeout=5m &&
  kubectl -n cma exec "copy-workspace-$SANDBOX" -- tar -C /workspace -cf - . > "$SANDBOX.tar"
kubectl -n cma delete pod "copy-workspace-$SANDBOX"
```

The commands wait for `copy-workspace-$SANDBOX` to become Ready, write the archive, and delete the pod. The environment's namespace goes after `-n`.